Claude Enterprise in AWS Marketplace lets companies give their employees three products in a single seat: Chat, Claude Cowork and Claude Code. It comes with enterprise admin controls. Among the ways to work with Claude and AWS that Anthropic lists, this one is for employees, as distinct from options for developers building products, such as Claude on Amazon Bedrock.